Changing `env.AWS_REGION` alone does not move one workflow of Anthropic's archived riv2025-long-horizon-coding-agent-demo to a new region, since its boto3 client ignores that setting and uses `region_name='us-east-1'`. Those two region values are half of a set of four must-fix items. The remaining pair live in the inline Python script: an `AGENT_ARN` string with a literal account number and region, and the original runtime ID serving as the default in `os.environ.get('AGENTCORE_AGENT_ID', ...)`. LEARNINGS.md lists all four in its audit of `stop-agent-on-close.yml`.